**Seeing which federation issuers an organization has**

To find out which federation issuers exist in your organization, send a GET request to the Claude API path `/v1/organizations/federation_issuers`. This operation is named List Federation Issuers, and the Claude API reference files it among the beta organization endpoints. Authenticate with an `org:admin`-scoped OAuth access token, since an Admin API key will not work here. By default the answer covers only issuers that have not been archived.